Deciding whether a planned hire should be structured as an employee, an independent contractor (IC), a temp or a vendor depends on jurisdiction-specific tests, and the label a team wants may not match the facts. Running those tests on a proposed engagement and flagging such misclassification gaps is the job of worker-classification, a skill in the employment-legal plugin of Anthropic's claude-for-legal repository on GitHub. Existing relationships fall outside its scope, since it is prospective only, and users with one are told to consult counsel.